# Glossary: four terms behind the Messages API versus Claude Managed Agents choice

Claude Platform opens the Claude models found in claude.ai and Claude Code to your own programs. You can build on it by running an agent loop yourself on the Messages API, or by handing the loop, the tools and the sandbox to Claude Managed Agents. The terms below explain where the two paths differ.

**Agent harness.** The machinery around a model that keeps an agent working. Claude Managed Agents is a prebuilt harness that runs on managed infrastructure, and it fits complex, long-running agents. The Messages API is direct access to Claude models instead, which makes it the better match for single-turn responses and low-level control.

**Tool loop.** The repeated cycle in which an agent uses tools and continues working with the results. On the Messages API, writing this loop is the developer's job. Under Claude Managed Agents, Anthropic runs it, together with multiagent orchestration, meaning the coordination of several agents.

**State.** What carries over from one step to the next. A Messages API application manages its own conversation history. Claude Managed Agents has sessions, and a session keeps both the history and the files.

**Sandbox.** The environment in which an agent does its work. The Messages API does not supply one, so you bring your own. Claude Managed Agents gives you a choice between a Linux container that Anthropic hosts and a self-hosted sandbox.

Applied to two projects: an endpoint that rewrites one paragraph per request needs a single turn and belongs on the Messages API. An agent that works through many steps and accumulates files along the way matches Claude Managed Agents.